Mei and two colleagues are halfway through designing a change to the Model Context Protocol (MCP) specification. Before spending more weeks on it, they want to hear whether the overall approach raises serious objections or depends on work happening elsewhere.

A pre-review fits this stage. It is a way to discuss a proposal's direction, dependencies and major concerns before the proposal is complete. A working group lead or a Core Maintainer can request one, and the entry in the SEP review queue (the list of specification proposals awaiting review) records that the request is for pre-review and not formal review. Mei asks her working group lead to make the request.

The outcome is feedback for the authors. A pre-review does not approve the proposal, and it does not reserve a place in a release, however encouraging the discussion is.